The local session list endpoint in Anthropic's Compliance API does not reject an older `page` token. It accepts the token but re-evaluates it against the current retention boundary, and that re-evaluation can skip sessions. For this reason a list walk, meaning one pass through all the pages, should be completed within 24 hours.